A bioinformatician is writing the record for a score that was computed from one particular sample. He has its name and value, but nothing in the record says which sample the number came from.

The field classification guide of the instrument-data-to-allotrope skill (Bio-Research plugin, anthropics/knowledge-work-plugins) says calculated values in the Allotrope Simple Model (ASM) must always be linked to their source data with a `data-source-aggregate-document`. That block sits beside `calculated-data-name`, `calculated-result` (a value and a unit) and `calculated-data-identifier`. Inside it, a `data-source-document` array lists entries with a `data-source-identifier` and a `data-source-feature`:

```json
{
    "calculated-data-name": "DIN",
    "calculated-result": {"value": 5.8, "unit": "(unitless)"},
    "calculated-data-identifier": "TEST_ID_147",
    "data-source-aggregate-document": {
        "data-source-document": [{
            "data-source-identifier": "TEST_ID_145",
            "data-source-feature": "sample"
        }]
    }
}
```

In the guide's words, this declares: "DIN 5.8 was calculated from the sample at `TEST_ID_145`."